Two designs on a reviewer's desk each contain one risky asparagine-glycine pair, and she has to decide whether they are equally troubling. A bare motif count cannot settle it. The developability checks reference of Binder Gauntlet, Anthropic's skill for designing and checking de novo miniprotein binders, tells Claude to record four things for every chemical-liability hit. These are the position, the relative SASA (solvent-accessible surface area) of the residue or residues from freesasa on the monomer model, the secondary structure from DSSP, and whether the hit lies in the designed interface. A hit counts as interface when any heavy atom is within 4–5 Å of the target in the complex model. The stated reason fits her case: "An NG in a buried helix core and an NG in an exposed interface loop are different risks — say which."